**Q: New to the MCP Inspector TUI. I keep pressing the left and right arrows and the tab doesn't change. How do I get around?**

The `Left` and `Right` arrows switch tabs only when the tab bar has focus. In the MCP Inspector TUI, `Tab` and `Shift+Tab` move focus through the panes in this order: server list → tab bar → list → details. Move to the tab bar and the arrows will work, or press a tab's letter instead, such as `t` for Tools or `r` for Resources.

`Up` and `Down` depend on the focused pane: they select a server, move through a list, or scroll the details. `Enter` acts on the current item, selecting it, executing a tool or fetching a resource.